**Quick one: poll a Managed Agents session from Java and print each event with its type?**

List the session's events through the beta client, iterate the auto-pager, and print `event.type()` in front of the event object:

```java
for (var event : client.beta().sessions().events().list(session.id()).autoPager()) {
    System.out.println(event.type() + ": " + event);
}
```

Each iteration prints the event's type, a colon, and then the event itself. `session` is the Claude Managed Agents session you created earlier, and `client` is your Anthropic Java SDK client, for example from `AnthropicOkHttpClient.fromEnv()`. The loop reads past events, meaning those the session has already produced. To receive events live as they happen, use `client.beta().sessions().events().streamStreaming(session.id())` instead.